**Trading Comps and Precedent Transactions Compared**

Two of the valuation methods in the `valuation-methodologies.md` reference of the initiating-coverage skill (equity-research plugin, Anthropic's anthropics/financial-services repository) value a company by looking at similar companies. They differ in which prices they observe.

| | Trading comparables | Precedent transactions |
|---|---|---|
| Basis | How similar companies are valued in public markets | Prices paid for similar companies in M&A deals |
| Reflects | Current market sentiment and relative valuation | Control premiums and strategic value |
| Industry test | Same industry or sector, as the primary criterion | Same or similar industry |
| Size test | Comparable market cap and revenue | Within 0.5x to 2x the target's size |
| Other likeness | Business model, revenue streams, growth, margins, end markets, geographies | Business characteristics |
| Typical universe | 8-15 companies at first, 5-10 at the end | A minimum of 5-10 transactions |
| Left out | Companies with unique circumstances | Withdrawn deals |

Timing is a selection criterion for precedent deals: the reference prefers announced and closed transactions from the last 3-5 years and weights recent ones more heavily.

Trading comps proceed in six steps. The analyst selects comparable companies, gathers financial information, calculates multiples, analyzes and selects them, applies them to the target, and selects the appropriate multiple.

Precedent analysis uses the same multiples but builds them on transaction value, which is the equity purchase price plus assumed debt minus cash acquired. Dividing that value by the acquired company's Last Twelve Months (LTM) revenue, EBITDA or EBIT yields EV/Revenue, EV/EBITDA and EV/EBIT, where EV is enterprise value, EBIT is earnings before interest and taxes, and EBITDA also excludes depreciation and amortization.